**Quick check before I scope a Flutter build: the Zoom Video SDK has helpers for whiteboard and virtual backgrounds too, right?**

Yes. The Flutter module map in the partner-built Zoom plugin, kept in the anthropics/knowledge-work-plugins repository, lists both among the Zoom Video SDK's media and session helpers. They share one entry with two other kinds of helper, and the full line reads "subsession, whiteboard, virtual background, phone/CRC helpers".

For scoping purposes, that means four areas are named in that entry: subsessions, whiteboard, virtual background and phone/CRC. The Zoom plugin's map gives these as an inventory of what exists, alongside the entries for audio, video, share and chat helpers. It does not spell out class names or methods for them.